# SEP-1303 and what a model sees when an MCP tool call fails

The Model Context Protocol (MCP) lets a language model use tools that a server exposes. An MCP client, the application that sits between the model and the server, sends a `tools/call` request and handles the reply. When the server rejects the call, it can report the failure in one of two ways, as a Protocol Error or as a Tool Execution Error, and the choice decides who learns about it.

SEP-1303, titled "Input Validation Errors as Tool Execution Errors", describes the difference. A Protocol Error is caught by the MCP client at the application level and goes no further. Tool Execution Errors are the only kind passed back to the model. A server that answers bad arguments with a Protocol Error has, from the model's side, explained nothing.

This matters because, in the proposal's reasoning, language models are able to read a validation message, work out which parameter was wrong and send a new `tools/call` with better values. That ability depends on one condition: the feedback has to arrive in the model's context window. SEP-1303 therefore proposes that input validation errors from tools be treated as Tool Execution Errors, so that the model can correct itself and finish the task without a person stepping in.

The proposal is a Standards Track SEP written by @fredericbarthelet and created on 2025-08-05. Its status is Final, and it is preserved as a record of the design as it was accepted. Changes made to MCP after finalization do not appear in it, so implementers should take binding requirements from the current MCP specification and its changelog.